The tres-report-analyzer skill in the TRES Finance plugin for Claude Code gives tab signatures for two TRES exports that both contain `Summary` and `Inventory Reconciliation`. A Ledger Reconciliation export adds `Running Token Reconciliation`, `Running Fiat Reconciliation`, `Historical Token Reconciliation`, `Historical Fiat Reconciliation` and `Roll Forward Reconciliation`, for seven tabs in all. A Cost Basis Roll Forward export instead adds a `raw_data` tab that holds Cost Basis columns and is about 29 columns wide.